Before merging, Amara's team checks two things on the MCP server behind its furniture store: whether the product-preview tool has an MCP App, and whether the tool schemas are portable. Her script used to report either failure as "check failed", leaving reviewers to guess. The MCP Inspector CLI gives each outcome its own exit code.

Exit `2` comes from the `--app-info` probe and means that no MCP App was found on the tool. Exit `6` comes from `--strict`, which turns the schema portability check of `tools/list` into a gate, and means that it found a tool-schema portability problem of error severity:

```bash
mcp-inspector --cli node build/index.js --method tools/list --strict
```

Amara's script now reads the exit status, printing "no MCP App on this tool" for `2` and "schema portability error" for `6`.